Migrating a decade of recipes into a publisher's new cookbook database is expected to take an agent about ten hours. The developer kicks it off at 8 p.m., sends nothing further and goes home. By morning the work is only partly done, with no progress after about 2 a.m.

She is running a Managed Agents session on Claude Platform on AWS, the Anthropic-operated service reached through AWS authentication. On this platform, a session can run autonomously, meaning with no user events, for at most 6 hours before it needs reauthentication. Sending any user-role event continues the session, so she sends one and the migration can carry on. For future jobs longer than 6 hours, her application should be ready to send a user-role event instead of assuming an unattended run to the finish. The cap is one of three Managed Agents differences from the first-party platform.